Not every request in a Claude API Message Batch necessarily produces a response, so PHP code checks the outcome of each entry before reading its message. A request may have errored, been canceled or expired; otherwise it succeeded. The Claude PHP SDK records which of these happened in `$entry->result->type`, as `'errored'`, `'canceled'`, `'expired'` or `'succeeded'`, and places the response of a succeeded request in `$entry->result->message`.

```php
foreach ($client->messages->batches->resultsStream($batch->id) as $entry) {
    if ($entry->result->type !== 'succeeded') {
        continue; // 'errored', 'canceled' or 'expired'
    }
    $message = $entry->result->message;
}
```